# Briefing: the Ampolletta plugin for Claude

Ampolletta is a plugin made by GLP Labs. It has a listing in the Claude marketplace at https://claude.com/marketplace/plugins/ampolletta, where it is filed under the category Claude settings.

**Purpose.** The listing describes Ampolletta in a single tagline about Claude's usage limits, written in two languages. The English version reads "Claude's usage limits always in view, in plain words". The Italian version follows it: "I limiti di Claude sempre in vista, in parole semplici". By that description, the plugin keeps the usage limits visible and states them in simple language.

**Contents.** Marketplace listings itemize a plugin's components under the heading "What's included". For Ampolletta that list has one entry, register.tsx, and the entry is labeled as a hook.

**Developer tier.** Ampolletta carries the Verified tier. The marketplace explains the label in these words: "Verified plugins come from developers whose identity Anthropic has verified." The statement concerns who the developer is, so in the case of Ampolletta it means that Anthropic has verified the identity of its developer, which the listing names as GLP Labs.

| Field | Value for Ampolletta |
|---|---|
| Made by | GLP Labs |
| Developer tier | Verified |
| Category | Claude settings |
| Included component | register.tsx (hook) |
| Tagline languages | English and Italian |